**Q: Team plan owner here. How do I switch artifacts on for everyone?**

It takes two settings, and the order matters. Start in Organization settings > Capabilities and turn on "Cloud code execution and file creation." After that, open Organization settings > Artifacts and turn on Artifacts. The steps are the same for Claude Team and Enterprise organizations, and you need to be an Owner, a Primary Owner, or (on Enterprise) in a custom role with the appropriate admin permissions.

With Artifacts on, your users can create artifacts, publish them to a shareable page that Anthropic hosts, and share them with others inside your organization. Sharing outside the organization is controlled by separate settings.